Dev fixed a typo in a hobby game's scoring code and then noticed he had been working directly on main. He wants the fix up for review without separately branching, committing, pushing and filling in a pull request.

One command from Anthropic's Commit Commands Plugin for Claude Code does the whole sequence:

```bash
/commit-push-pr
```

Because he is currently on main, it first creates a new branch; that step happens only in that case. It then stages and commits his changes with an appropriate message and pushes the branch to origin. Next it creates the pull request using `gh pr create`, a command of the GitHub CLI, and finally it provides the PR URL so he can review the result.

For this to work, the GitHub CLI (`gh`) must be installed and authenticated, and his repository must have a remote named `origin`.